**Handover memo: the Java order service and the Rust ingest worker**

Both of these services will call Claude Models on Google Cloud (Anthropic managed), the Claude API that Anthropic runs and that we reach through our Google Cloud project. The SDK client for this offering is in beta in both languages.

*Confirm first.* The Google Cloud project needs an active subscription, and its Anthropic organization must have completed setup. Have the project ID and a workspace ID (the `wrkspc_` identifier from the Claude Console) ready, along with an identity that's authorized to call. Anyone developing locally also needs the gcloud CLI installed.

*Java order service.* The client is `GoogleCloudBackend`. It takes two artifacts at version 3.27.0, the core SDK and the Google Cloud module. In Gradle:

```kotlin
implementation("com.anthropic:anthropic-java:3.27.0")
implementation("com.anthropic:anthropic-java-google-cloud:3.27.0")
```

A Maven build declares the same pair as two `<dependency>` entries with group ID `com.anthropic`, artifact IDs `anthropic-java` and `anthropic-java-google-cloud`, and version `3.27.0`.

*Rust ingest worker.* The client is `google_cloud::Client`. Add the `anthropic` crate with its `google-cloud` feature turned on, then add `tokio` with two features:

```bash
cargo add anthropic --features google-cloud
cargo add tokio --features macros,rt-multi-thread
```

*Shared configuration.* Both services learn their project and workspace from the environment. Set `ANTHROPIC_GOOGLE_CLOUD_PROJECT` to the Google Cloud project ID and `ANTHROPIC_GOOGLE_CLOUD_WORKSPACE_ID` to the workspace ID. The `ant` CLI picks up the same two variables, so an engineer running a current version of it can reuse the values.